The facebook-post-community-response-triage skill belongs to Facebook Posts Skills - Automations.app, a Claude marketplace plugin of 12 Agent Skills. As the listing describes it, the skill triages comments that are supplied to it from owned organic Facebook Page posts, and it drafts privacy-respecting replies that a human reviews. The skill is meant for organic Page posts only. Ads, Reels and publishing fall outside what it covers.